What If the Lookout Built This is a Claude marketplace plugin from Lex at SigmaStudioz, and its review compares two harms. According to the listing, the harm of shipping carelessly is weighed against the harm of waiting. The review also fits the work to one person's hours. It is given as a plain verdict when a user asks to have the Lookout take a look.